Deep in a real-estate listing writer sits a patch that edits outgoing Claude API requests so that they carry a different API version label. The new maintainer wants the patch gone and the same effect from supported options.

The label is the `anthropic-version` header, which the Anthropic Python SDK normally sets by itself. Two parameters replace it. `default_headers` goes to the `Anthropic` constructor and applies to all of that client's requests, while `extra_headers` goes to an individual call and applies there alone.

```python
from anthropic import Anthropic

# All requests
client = Anthropic(
    default_headers={"anthropic-version": "My-Custom-Value"},
)

# One request
client.messages.with_raw_response.create(
    max_tokens=1024,
    messages=[{"role": "user", "content": "Hello, Claude"}],
    model="claude-opus-5-6",
    extra_headers={"anthropic-version": "My-Custom-Value"},
)
```

Neither route is free of risk. Overriding a default header might leave the SDK with incorrect types, and its behavior might become unexpected or undefined.